To make a cheaper configuration safe, a developer of a chemistry homework checker built on Claude tried a workaround. He lowered the effort setting, ran his eval once, listed the questions that failed, and hard-coded a route sending those question types to the costlier setup. On the next run, several listed questions passed and different ones failed.

The workaround assumes that lower effort breaks a fixed set of cases, and it does not. Failures move between runs, because shallower thinking fails wherever the margin is thin. A list from one run is a sample of thin-margin cases, so routing on it does not capture the cases that fail next time.

In an eval-driven cost-reduction search, he drops the list and runs the whole eval several times at each effort level. He accepts the cut only if aggregate quality is non-inferior, meaning no worse than his current configuration.